**Team style guide: passing request bodies to `ant` in shell scripts**

These rules apply to any script that sends a JSON or YAML body on stdin to Anthropic's `ant` CLI instead of, or alongside, flags.

**Rule 1. Have the body ready at launch.** Use a heredoc for inline text, a redirect such as `ant beta:agents create < agent.yaml` for a file, or a here-string (`<<<"$body"`) for a variable. Here-strings work in bash and zsh. All three forms have their data in place before `ant` begins, which output from a still-running command does not guarantee.

**Rule 2. Capture generated output first.** Write:

```sh
body=$(python3 gen.py) && ant ... <<<"$body"
```

The `&&` matters: it stops `ant` from running when the generator fails.

**Rule 3. Keep secrets in required fields out of here-strings.** The shell can store a here-string in a temp file. When a required field carries a secret, deliver the captured variable through `printf` instead:

```sh
printf '%s' "$body" | ant ...
```

The case to remember is the beta command `ant beta:vaults:credentials create`, where the required `auth` field is the secret. Should `ant` miss the piped body there, it halts without sending a request.

**Rule 4. Escape a leading `@` in outside text.** In a stdin body, `ant` reads a string beginning with `@` as the name of a local file and sends that file. A generator that copies in text you don't control, such as a message typed by someone else, must escape the first character of such strings. JSON bodies spell the escape `\\@`.